`rerank()` calls Voyage AI's rerankers, models that take a query and a list of documents and return the documents ranked by relevance to that query. `rerank-3` has the highest accuracy and is recommended for most applications. `rerank-3-lite` is optimized for latency and cost. `rerank-2.5` is the previous generation of `rerank-3`, and `rerank-2.5-lite` is the previous generation of `rerank-3-lite`. All four have a context length of 32,000 tokens.